**I run IT for a US school district. What admin features come with the Enterprise version of Claude for Teachers?**

Anthropic lists four items in the free Enterprise offering of Claude for Teachers for US K-12 schools and districts. The first is single sign-on, which lets staff log in through the organization's existing sign-in system. The second is role-based access control, where permissions follow a person's role. The third is domain capture, and the fourth is a K-12 data processing agreement, a contract that covers how data is handled. These four come with the Enterprise account that a school or district uses to bring Claude for Teachers to every teacher, and the offering is free for qualifying organizations.